`/code-review` is the slash command of the code-review plugin in Anthropic's GitHub repository anthropics/claude-plugins-official. Its definition is the Markdown file `plugins/code-review/commands/code-review.md`, which opens with frontmatter, a block of settings between `---` lines. That block gives the command a one-line description and sets `disable-model-invocation` to `false`:

```yaml
description: Code review a pull request
disable-model-invocation: false
```